# Troubleshooting Claude Tag in a Slack group DM

These entries cover Claude Tag, which is Claude in Slack, in a group direct message that includes Claude along with several people.

## Claude does not answer in the group DM

Two things are worth checking. The first is the participant list, since who is in a group DM can change whether Claude answers there. The second is configuration: admins have settings that stop Claude Tag from answering in group DMs. Ask an admin to look at both the membership of the conversation and those settings.

## Claude cannot reach a tool the group expected it to use

Access in a group DM comes from the connections an admin set for the workspace and the organization. If a system such as an issue tracker or a data warehouse is not among those connections, it is not part of the shared access. Ask an admin which connections are set at those two levels.

## Claude is not using a connector from my claude.ai account

Your personal connectors, meaning those on your own claude.ai account, are not switched on just because you are in the conversation. Claude Tag uses them in a group DM only when the task is one you asked for and you have allowed the use, which is how they work in a channel as well. Make the request yourself, and approve when Claude asks.

## A colleague's request cannot use my connector

This is expected. Your approval covers your own task. A request from someone else relies on the admin-set connections, or on that person's own connectors once they allow it for their own task.